zoom-erp-chatbot-sample is Zoom's Team Chat sample for Enterprise Resource Planning (ERP) integration with scheduled alerts. According to the sample selection guide in the Zoom plugin for Claude, it is the one to choose if you are building enterprise integrations, need scheduled notifications, or want approval workflows. The plugin rates this Node.js sample Advanced.